**Q: I heard the file path suggestions in Claude Code were sped up with something written in Rust. Is that so, and was there anything for VS Code users in the same release?**

That is accurate. Claude Code 2.0.34 improved file path suggestion performance with a native Rust-based fuzzy finder.

VS Code users did get something in that version: the extension added a setting to configure the initial permission mode for new conversations, meaning the permission mode that a conversation starts in. Those two items make up the whole of Anthropic's changelog entry for 2.0.34, which followed 2.0.33, the release in which native binary installs began to launch quicker.